**Testing the commerce-agents shopping agent core**

To check the code that all three runtime paths of the shopping agent share in anthropics/commerce-agents, a developer runs the test suite of the `shopping_agent` package. Anthropic's repository keeps those tests in a `tests` directory inside `shopping-agent/core`, and the tool that runs them is pytest. The full invocation passes that directory as the argument:

```bash
pytest shopping-agent/core/tests
```